The `rfq-to-quote` skill in Claude for Manufacturing states that its chain does not run in one sitting, and that building it as though it does is the main way it goes wrong. Steps 1 to 5 happen when the RFQ (request for quote) lands. The chain then pauses while the customer answers, often for days. The skill calls that wait usually the longest single stretch in quote turnaround and tells Claude to treat the inquiry as resumable state.